**Q: I spotted `status: "running"` on a tool result in a colleague's Claude API code. What is that, and should all my results have it?**

That field belongs to async tools, an optional Claude API feature meant for slow custom tools. Your results only need it if you use that feature.

Normally, when Claude returns one or more `tool_use` blocks (tool calls), you reply with a `tool_result` block for each, all in the next user message. With async tools, a slow call still gets its `tool_result` block in that next message, but the block can have `status: "running"`. You then send the tool's output in later messages.

Picture a turn with a quick lookup and a lengthy report job. The lookup's result and the job's running status go back together, and the report follows afterward.